Teams that call Claude through Microsoft Foundry, Claude Models on Google Cloud (Google managed), Claude Platform on AWS, Amazon Bedrock or the Claude API can all request a conversation summary in the background, at beta status on each. Those on Amazon Bedrock's `bedrock-runtime` use the InvokeModel API and put the beta inside the body of the request. In Python SDK code, the opt-in is `betas=["compact-2026-09-04"]` on a `client.beta.messages.create` call. The feature is background compaction, and its beta header is `compact-2026-09-04`.